The infringement-triage skill in the ip-legal plugin (Anthropic's claude-for-legal repository) gives Claude a fixed first instruction: read the practice profile, the configuration file that the plugin's cold-start interview writes. The file lives here:

```
~/.claude/plugins/config/claude-for-legal/ip-legal/CLAUDE.md
```

If the profile still contains `[PLACEHOLDER]`, Claude is told to stop and direct the user to `/ip-legal:cold-start-interview`, the command that configures it.